The attestation has no place in the user profile of an end customer who won't use Enterprise Frontier Safeguards (EFS) on Amazon Bedrock. A platform, the company that serves Claude to such customers, still creates the profile in its Anthropic organization, since the profile is what identifies the end customer to Anthropic. It omits the attestation during creation. After that, the platform sends the profile's ID on the customer's requests and doesn't set up a Bedrock project for them.